After a job wraps up, the office manager of a plumbing business has to bill the customer and correct an amount on an earlier quote. He has read reports through Claude before and asks whether he can enter and change records that way too, or only look at them.

NumbersGame MCP, the Claude marketplace listing that connects QuickBooks Online and Xero to Claude, writes back to the ledger as well as reading from it. Its listing states that it creates and updates eight kinds of record: invoices, bills, payments, journal entries, credit memos, estimates, purchase orders and sales receipts. Both of the manager's tasks fall within that list. He can ask Claude to create the invoice for the finished job and to update the existing estimate, and the changes are written to the company's books.